# Troubleshooting: a Claude Agent SDK agent works locally but fails when deployed

The Claude Agent SDK spawns the Claude Code CLI (`claude`) as a subprocess whenever your code calls `query()`. Identify the stage at which that subprocess failed.

## The CLI is not found at service start

*Python.* The container or service manager launches your application with a `PATH` that differs from your shell's. An install that works at your prompt is then invisible to the process. Check the `PATH` that the service actually receives.

*TypeScript.* There are two causes to check. The image build may have skipped the SDK's optional dependencies, or `pathToClaudeCodeExecutable` may name a file that doesn't exist in the image.

## The CLI is in the image but won't launch

Compare the binary with the container: Claude Code can't start from a binary built for a different architecture or libc. Also check the file mode, because the image build may have removed the execute permission.

## The process exits mid-run

Expect the error to vary. What your application receives depends on the SDK language and on whether the CLI reported an error result before it exited. Note both details when you investigate.

## Also check: the `env` option

The two languages treat `env` differently. TypeScript uses it to replace the subprocess environment, so inherited variables such as `PATH` and `ANTHROPIC_API_KEY` survive only if you spread them in:

```typescript
options: {
  env: {
    ...process.env,
    CLAUDE_CONFIG_DIR: configDir,
  },
}
```

Python merges `env` on top of the inherited environment, so no spread is needed there.